**Q: Our design lead worries that AI-built screens will drift from our design patterns. I told her the Figma connector for Claude can read things like variables and layouts out of the design. Was I right?**

Yes. The Figma MCP server, listed as the Figma connector in the Claude marketplace, can extract design context from a design's layers. Three kinds of information are named on the listing: variables, components and layouts. The stated reason for pulling them out speaks directly to your design lead's concern, because the listing says the extraction is meant "to ensure builds adhere to design patterns." The feature appears there under the heading "Extract design context from layers."